**Content capture** is the organization-wide setting that chooses which content, beyond metadata, Cowork's OpenTelemetry events carry (monitoring is for Team and Enterprise plans). To set it, go to **Organization settings > Data and privacy**, open the Cowork item under **Monitoring** (such as **Cowork and Cowork in the cloud**), select a checkbox for each kind of content the collector should receive, and save. Doing so takes a role that can change **Data and privacy** settings, such as Owner. Not every organization has the checkboxes yet; those without them use the per-device `otlpContentCapture` key.